Imagine a Claude coding agent that has just begun its fourth context window and needs the servers running, the test suites executed and the linters run, as it did in the windows before. Repeating that effort is avoidable if the steps were captured in a script earlier in the task. For this reason, prompts for multi-window work can encourage Claude to write a setup script that handles server startup gracefully along with tests and linting. `init.sh` is an example name for such a convenience tool.